Noor is replacing a publicist's MacBook. She ran the Claude for M365 export from the `claude-for-msft-365-install` plugin, using `/claude-for-msft-365-install:export-data`, and is ready to wipe the old machine. The publicist uses Claude heavily in Outlook and wants everything the add-in stored to be kept.

The script's output alone isn't complete on macOS, because it skips two databases: `claude-mail-style` and `claude-chat-history-second`. To keep them, Noor closes Office and then copies each Office app's storage folder in addition to the export. For Outlook, the folder is:

```
~/Library/Containers/com.microsoft.Outlook/Data/Library/WebKit/WebsiteData
```

She does the same for the other Office apps where the publicist uses the add-in. The copies belong off the device and outside the user's profile, and they should be treated as a secret.